**Q: Git for Windows is installed, but Claude Code can't find Git Bash. How do I point it there?**

Give Claude Code the location of `bash.exe` through the `CLAUDE_CODE_GIT_BASH_PATH` environment variable, placed under the `env` key of your Claude Code `settings.json` file:

```json
{
  "env": {
    "CLAUDE_CODE_GIT_BASH_PATH": "C:\\Program Files\\Git\\bin\\bash.exe"
  }
}
```

The backslashes are doubled because the path is a JSON string. If your copy of Git Bash lives somewhere else, use that path. This setting applies to Claude Code on native Windows, where Git Bash comes from Git for Windows and is what the Bash tool uses to run shell commands.